**Q: I've heard that good documentation makes a model's vulnerability findings more accurate. Is there anything behind that?**

There is a report from one team that supports it. In Anthropic's guide "Using LLMs to secure source code" (May 27, 2026), which covers security work with Claude Opus, that team noticed a pattern across its findings: the model performed best on systems with well-documented threat models, system design docs, requirements and constraints. A threat model here is the definition of what counts as a vulnerability in a given system. When it was well-defined, the team said, the model's findings "were exploitable 90 percent of the time." The 90 percent figure is that single team's observation as quoted by Anthropic, and it is conditional on the threat model being well-defined.